# How to Start a PIA with `/privacy-legal:pia-generation`

The privacy-legal plugin in the GitHub repository anthropics/claude-for-legal includes a skill, `pia-generation`, for drafting a Privacy Impact Assessment (PIA).

**1. Recognize the occasion.** The skill is meant for moments when a user describes a new data processing activity or says one of the following:

- "write a PIA"
- "privacy impact assessment for"
- "do we need a PIA for this"
- "privacy review this feature"

**2. Invoke the command.** Pass a feature name or description as the argument:

```
/privacy-legal:pia-generation "Location sharing feature"
```

A link to a PRD also works, and the intake can pull from that document:

```
/privacy-legal:pia-generation
PRD: [Drive link]
```

**3. Expect a check on need before any drafting.** After loading the team's PIA house style (trigger, structure, depth, sign-off) from `~/.claude/plugins/config/claude-for-legal/privacy-legal/CLAUDE.md`, the skill asks whether a PIA is required at all. It directs Claude to look at two things: the house trigger, which is the team's own criterion, and the mandatory-assessment triggers of each applicable regime. The second must be researched, with primary sources cited and their currency verified.

**4. Answer the intake.** These are the product-team questions that feed the assessment.

**5. Review the draft.** The PIA is written in house format and includes a privacy policy consistency check. It comes out with a conditions list and named owners, and it is routed for sign-off.